Marta is building a desktop assistant that talks to a protected Model Context Protocol (MCP) server over HTTP. To save effort, she appends the user's access token to the URL as a query parameter, and only on the first call.

Both shortcuts break the MCP authorization specification, version 2026-07-28. Authorization is optional in MCP, and this flow is defined for HTTP-based transports. Where it is used, access token handling MUST conform to OAuth 2.1 Section 5, "Resource Requests". Her assistant is the MCP client, so it MUST carry the token in the Authorization request header:

```
Authorization: Bearer <access-token>
```

That header belongs on every HTTP request the client sends to the server, not just the opening one. Access tokens MUST NOT appear in the URI query string, so Marta removes the parameter from her URLs and sets the header on each call.